**Before I put this in a proposal: can I describe Enterprise Frontier Safeguards for our customers' traffic as a finished, all-models feature?**

No. Offering Enterprise Frontier Safeguards (EFS) to your customers is in beta, and it runs on select models. EFS lets eligible customers use supported Claude models with their safety data in a bucket that you or they hold. The model list depends on where you reach Claude. On Amazon Bedrock (bedrock-runtime) and Claude Models on Google Cloud (Google managed), the Messages API covers Claude Fable 5.2, Claude Fable 5.1 and Claude Fable 5. The Claude API list is longer and includes Claude Opus 5.6, Claude Sonnet 5.6 and Claude Haiku 5.5. Anthropic's main setup steps for platforms are written for Claude Platform, so other platforms need their own instructions.